**Position is the wrong way to locate Claude's answer**

Indexing into the first slot of a Claude API response's content assumes the answer sits there. With thinking included, that slot belongs to a `thinking` block, which has no `text` field, and the lookup fails. Both approaches in Python:

```python
# Fails when the response includes thinking
answer = response.content[0].text

# Selects blocks by type
for block in response.content:
    if block.type == "text":
        print(block.text)
```

The dependable selector is the block's `type`.